About 100 tokens is the standing context cost of each installed Agent Skill on Claude Platform, paid whether or not the Skill ends up being used. Agent Skills are filesystem directories that give Claude domain-specific expertise. The tokens cover the Skill's `name` and its `description`, both written in YAML frontmatter, which Claude loads at startup and includes in the system prompt. In the three-level loading scheme that Skills follow, this always-present layer is known as Level 1, or metadata.